Dmitri handles budgeting for a software company and sees that one colleague's Claude usage runs to millions of tokens. A single total tells him little, and he wants to know how much was input, how much came from cache and how much was output.

The Claude API's legacy Get Per-User Token Usage endpoint, `GET /v1/organizations/analytics/user_usage_report`, gives that breakdown on each row:

- `uncached_input_tokens`: uncached input tokens processed.
- `cache_read_input_tokens`: input tokens read from the cache.
- `cache_creation`: an object with input tokens for cache creation.
- `output_tokens`: tokens generated.
- `total_tokens`: the count across all token types, which the default `order_by` sorts on.

A sample row has 1284500 uncached input tokens, 3200000 cache reads and 891000 output tokens. The endpoint requires a Claude Enterprise plan and a `read:analytics` key. New integrations should use `GET /v1/organizations/analytics/usage`.